Priya manages laptops at a logistics firm. She pushed a small MDM profile to Claude Desktop that set only an update policy, expecting nothing else to move. The next morning, tickets arrived about refused Linux sessions on Windows and build commands that couldn't reach the network.

Her profile set only app-behavior keys, the keys for things like update policy, restart windows, and network proxy. Such a profile leaves the user's local configuration in place. Even so, any MDM profile or policy for Claude Desktop changes some behaviors on the device. Among them are sessions in Windows Subsystem for Linux (WSL), shell commands in Code sessions, and file downloads from an SSH host or WSL.

Before deploying even a minimal profile, Priya should review `disableWslSessions` in machine policy, the **Allowed egress hosts** setting in each user's configuration, and `remoteFileDownloads`.